**I'm new to this and keep seeing the phrase "algorithmic philosophy" in Anthropic's algorithmic-art skill. What on earth does that mean?**

In the `algorithmic-art` skill from the `anthropics/skills` GitHub repository, the term has a specific definition: "Algorithmic philosophies are computational aesthetic movements that are then expressed through code." In practice it is a written statement of an artistic direction that Claude produces before writing any p5.js code.

The skill offers a comparison to make the idea concrete. It suggests approaching the first phase as writing a manifesto for a generative art movement, and the next phase as writing the algorithm that brings that manifesto to life. The philosophy is saved as a `.md` file, and the code then interprets it.